Someone who has nothing but the name of a business process can still start on a complete standard operating procedure (SOP), because the skill directs Claude to ask the right questions in that case. A description of the process or pasted existing docs are the other two accepted starting points. This is how `/process-doc` works, the process documentation command in the Operations plugin of Anthropic's anthropics/knowledge-work-plugins repository.